An authorization server that wants to decide by domain which Client ID Metadata Documents it accepts is allowed to do so under the 2026-07-28 Model Context Protocol (MCP) authorization specification, though nothing obliges it to. Implementers who take this route can consult the Client ID Metadata Document specification, where Sections 6.4 and 6.8 cover the approach. MCP refers to these MAY-level controls as domain-based trust policies.